# Structured outputs in the Claude Agent SDK

An agent built with the Claude Agent SDK answers in free-form text unless the developer asks for something else. Prose suits a chat window, where a person reads the reply. It works poorly when a program has to consume the answer.

Take a recipe app whose agent searches the web and brings back recipes. A typical unstructured reply looks like this:

```text
Here's a classic chocolate chip cookie recipe!

**Chocolate Chip Cookies**
Prep time: 15 minutes | Cook time: 10 minutes
```

Before the app can use this reply, its own code has to pull out the title, turn "15 minutes" into a number, split the ingredients from the instructions, and cope with formatting that is inconsistent from one response to the next.

Structured outputs remove that parsing step. The developer writes a JSON Schema, a description of the fields and types that the data must have, and the agent's final answer arrives as JSON in that shape. The recipe comes back with typed fields such as `"prep_time_minutes": 15` and `"cook_time_minutes": 10`, ready to pass to application logic, a database or UI components.

The schema describes the final result and leaves the agent's working method open. The agent can use any tools it needs, over multiple turns, and the validated JSON comes at the end.

The SDK performs the validation. It checks the agent's output against the schema and re-prompts the agent when the two do not match. These retries have a limit: if validation has not succeeded within it, the developer receives an error instead of structured data.